Every morning at nine, Priya, who leads a four-person backend team, opens Claude Code and types the same request: look over yesterday's commits and flag anything risky. On busy days she forgets, and the review slips to the afternoon.

Scheduled tasks in Claude Code Desktop remove that manual step. A scheduled task starts a new Claude session automatically at a time and frequency she chooses, so the review begins without her typing anything. The feature suits recurring work such as daily code reviews, dependency audits or update checks, and morning briefings that pull from a calendar and inbox.

Priya writes her review request once as the task's instructions and sets a daily schedule. If she makes it a local task, which needs Claude Desktop 1.1.5368 or later, it fires only while the app is open and her computer is awake.